A school librarian named Grace has just saved new wording for her skill that formats reading lists. The wording scored well in earlier tests, but she has not yet seen the edited skill fire in her agent, and she has ten minutes before the next class arrives.

With Agent Skills, putting an optimized `description` into `SKILL.md` is followed by verifying that the skill triggers as expected. The quick sanity check is to try a few prompts by hand. Grace makes sure the skill is registered and discoverable in her agent client, types a few realistic requests, and looks at whatever the client offers, such as execution logs, tool call histories or verbose output. The skill triggered if the agent loaded its `SKILL.md`, and it did not if the agent went ahead without consulting it. A stricter test uses fresh queries and an eval script.